**External sharing and email invitation defaults on Claude Team plans**

External sharing and email invitations outside your organization are two settings that govern whether Claude artifacts can leave an organization. On Team and Enterprise plans, an owner decides whether users may share artifacts externally. A Team plan begins with email invitations outside the organization turned on. External sharing begins turned off, with one exception: a Team that was created by upgrading a Pro, Max or Ultra account in place.